"Why is the agent still busy? I haven't approved anything yet." A developer of a newsletter publishing tool sees activity continue while the send step sits in his review queue.

This is how async tools work in Claude Managed Agents (beta, header `managed-agents-2026-04-01`). The agent calls tools from scripts, and an approval holds exactly one call. Three things can continue during the wait: the agent itself, its other scripts, and the other calls in the same script. The server can delay a call, but a pending approval doesn't pause the session.

His send step is a custom tool, so the holding is his job. His client keeps the call on hold and sends the newsletter only once the editor allows it. He should plan for the rest of the agent's work to proceed meanwhile.